**`workflows: {"type": "enabled"}` on a Managed Agents agent**

The `workflows` member of the `multiagent` field turns on dynamic workflows for an agent in Claude Managed Agents (beta), allowing it to start background runs of many agents in phases. In Python it is passed as a top-level argument when the agent is created or updated:

```python
multiagent={"type": "multiagent_20261001", "workflows": {"type": "enabled"}}
```

Claude Code has its own dynamic workflows, reached through its `Workflow` tool. That is a different feature from this agent setting.